Sensor summaries at a brewery are written by a Python script with no Google login of its own. A proxy in front of it adds the access token to each outgoing request. As a workaround, the developer passes the client a function that returns a made-up token.

The SDK client for Claude Models on Google Cloud (Anthropic managed) has a setting for proxies that attach the token: `skip_auth`. With it set, the client sends no `Authorization` header.

```python
from anthropic import AnthropicGoogleCloud

client = AnthropicGoogleCloud(skip_auth=True)
```

The fake-token function has to go, because `skip_auth` can't be combined with the credential options, such as a token provider or a Google credentials object. Other SDKs name the setting `skipAuth` (TypeScript, PHP), `SkipAuth` (Go), `.skipAuth()` (Java), `GoogleCloudClientOptions.SkipAuth` (C#) and `.auth(Auth::None)` (Rust).